**Q: We're building a chat UI on the Claude Agent SDK, and some jobs take ages. I figured users have to sit tight until Claude asks them something before they can add anything. True?**

They don't have to wait. Streaming input in the Claude Agent SDK lets your application supply additional context that Claude needs without waiting for it to ask. It is also what chat interfaces use so that people can send follow-up messages during long-running operations. A user who remembers halfway through that the app must work on tablets can say so while the job is still going. `AskUserQuestion` covers the opposite direction, where Claude decides to ask and writes the questions and options itself.